**Fetching a chat file's details from the command line**

With a file ID such as `claude_file_abc123` stored in `CLAUDE_FILE_ID` and a key stored in `ANTHROPIC_COMPLIANCE_API_KEY`, one curl command retrieves that file's metadata:

```bash
curl https://api.anthropic.com/v1/compliance/apps/chats/files/$CLAUDE_FILE_ID \
    -H 'anthropic-version: 2026-10-21' \
    -H "Authorization: Bearer $ANTHROPIC_COMPLIANCE_API_KEY"
```

Two headers travel with the request: the version header set to `2026-10-21` and a bearer `Authorization` header. The operation being invoked is the Claude Compliance API's Get file metadata endpoint, `GET /v1/compliance/apps/chats/files/{claude_file_id}`.